**My iPad keeps saying "Guided Access Unavailable." Does Tinyphone's Claude plugin deal with that?**

The Tinyphone plugin for Claude has a skill for this, `tinyphone-guided-access`, which covers Guided Access on iPhone and iPad when it fails. For cases where Guided Access will not start, the skill's listing names being outside an app, the Accessibility Shortcut, and the iOS 26 "Guided Access Unavailable" reports. It also covers the opposite problem, when Guided Access will not end. Tinyphone is listed in the Claude marketplace as a plugin that keeps only the apps you choose on a kid's or a parent's iPhone.